**Why an unmanaged agent stops mid-task on an earlier Claude model**

A long-running agent piles up file contents, reasoning and messages, then sends one more request and has it rejected by Anthropic's API. If nothing in the agent manages its context, the work ends there unfinished, with no way to go on. The cause is that the accumulated conversation has outgrown what the model accepts. For earlier Claude models, as the Claude Cookbook described on March 20, 2026, that ceiling is the 200K-token context window.